**Having alerts investigated before someone asks**

On-call engineers and SREs who work in Slack can have Claude look into an alert without waiting for a request, and can have it go over dashboards on a schedule. For this to work, an admin must have linked Datadog, Sentry or PagerDuty to the channel. These tools make up the monitoring category of connections in Claude Tag (Claude in Slack), and the use case they enable is "Watch monitors and alerts".